**Is it true that going all the way back to the Idea stage is a possible outcome of the Founder's Playbook's product-market fit diagnostic?**

Yes. Anthropic's "The Founder's Playbook: Building an AI-Native Startup" names three paths, and returning to the Idea stage is one of them. The other two are to adjust or to pivot. Its MVP stage chapter suggests running the diagnostic with Claude after three or more iteration cycles without meaningful movement toward product-market fit benchmarks. The founder supplies retention data, user feedback and the original problem hypothesis, then asks about segments that respond differently, positioning versus product problems, and whether product-market fit is realistic for the current product. The guide's instruction is: "Let the answers determine whether you adjust, pivot, or return to the Idea stage."